One fixed palette replaced by another fixed palette is the likely result of a vague design request. A prompt that only rules out cream, or only asks for something clean and minimal, tends to end this way and yields no variety. What works reliably is a concrete alternative spelled out in the prompt, for example hex values, a typeface description and a corner radius. The reason lies in how Claude Opus 4.8 behaves: its default style is persistent, while its adherence to explicit specs is precise.